**When elicitation's flat forms are not enough**

Elicitation lets a Model Context Protocol (MCP) server gather structured input, but it carries flat-form constraints. Some servers need more than that, such as a searchable picker, a chart, a live dashboard or an interactive form shown directly in the chat. Extending a server with widgets like these is the MCP apps path, and in that situation the `mcp-server-dev` plugin's `build-mcp-server` skill passes the work to `build-mcp-app`.